Claude Fable 5.2 (`claude-fable-5-2`) and Claude Mythos 5.2 (`claude-mythos-5-2`) share the same token limits. Each has a context window of 1M tokens by default. Each can also produce up to 128k output tokens for a single request. A developer choosing between the two models finds no difference in either figure.